**Q: I'm new to this field. What makes a customer service agent hard to build? A refund request seems simple enough.**

A: The difficulty lies in context. Anthropic's October 2026 article on Cresta, a customer experience company, gives three examples of what enterprise customer experience agents face. A customer may ask for a refund without saying which purchase they mean. Another may report a billing problem and a login issue in the same message. A third may request a refund after the return window has closed.

Getting these right can require the agent to look things up. It may need to check what the customer bought, the refund policy, the customer's account history, or the payment status before it can respond correctly.